**Session went `idle` with `requires_action` right after my worker picked it up. No error event. It has a memory store attached. What happened?**

That pattern matches a memory store mount failure. In self-hosted Claude Managed Agents (beta), a worker that cannot mount a memory store when it claims a session records the failure in its own log and fails the work item. The session emits no error event. What you see, shortly after the claim, is an `idle` session with a `requires_action` stop reason.

Read the worker log to find the cause. Messages to search for include `the work item carried no sessions token`, `something already exists at the memory store's path`, and `cannot create the memory store's folder`. After fixing the cause on the host, send a `user.interrupt` event so the mount is retried.